**Copied settings in a new region**

A ski resort booking service deployed its Claude-powered itinerary builder to a second region by copying environment settings from a staging project. The company intends this traffic to run in the workspace connected to its own bucket, and the developer needs to verify that before launch.

The thing to check is the credential. A Claude Platform request uses the workspace determined by the Developer API key or workspace ID sent with it. Enterprise Frontier Safeguards (EFS), the beta Zero Data Retention offering that writes Sealed Safety Data (encrypted prompts, responses and model reasoning) to customer-owned storage, applies per workspace.

If the copied key belongs to a staging workspace without EFS, those requests use that workspace and EFS doesn't apply. The developer replaces it with the key or ID of the workspace where EFS has taken effect.